A newly hired trading assistant already logs in to Clear Street every day and assumes that is enough to start asking Claude about the desk's positions. A colleague tells him there is one more step, and he wants to know what it is and who can do it.

The Clear Street Studio connector for Claude, which links Claude to a user's Clear Street accounts, requires a Clear Street Studio login with AI connector access enabled. An ordinary login without that setting doesn't meet the requirement. The marketplace listing says the way to turn it on is to contact your Clear Street representative. So he asks the representative to enable AI connector access, then signs in to the connector with that same existing login. Claude will see only the accounts and data his Studio permissions allow.